**Shown, summarized or hidden: one bill for Claude's thinking**

*My plan: keep thinking summaries on in staging, then change `display` in production so we stop paying for reasoning text and for the summarizing step. Sound right?*

That change won't lower your Claude API bill, for two reasons. First, you pay for the tokens Claude uses to think, and these are billed as output tokens whether or not the response shows them. The `display` setting controls how much of the thinking you see, and every value of it yields the same charge. Second, writing the summary of the thinking is free, so there is no summarizing fee to remove.

Pick `display` by what your product should show. To spend less on thinking itself, use a control such as a lower effort level.